**Does `session.status_idle` always mean my managed agent is done?**

No, look at why it went idle. In Claude Managed Agents (beta, `managed-agents-2026-04-01`), a `session.status_idle` event includes a `stop_reason` object, for example:

```
event: session.status_idle
data: {"type":"session.status_idle","id":"sevt_...","stop_reason":{"type":"end_turn"},"processed_at":"..."}
```

On `requires_action`, the agent has not finished, because the session is waiting on your client. It needs one of two replies. A paused tool call needs a `user.tool_confirmation` event that says `allow` or `deny`. An allowed call to a custom tool, one that your own code runs, needs a `user.custom_tool_result` event with the output. Post either reply to `/v1/sessions/$SESSION_ID/events`.